A travel-itinerary assistant keeps pulling opening hours from an outdated aggregator site. The traveler is deep into planning a two-week trip, and the developer doesn't want to discard the conversation just to steer the agent away from that site.

Domain filters in Claude Managed Agents (beta) can change in place. These are the per-tool web settings `allowed_domains` and `blocked_domains`, spelled `allowedDomains` and `blockedDomains` in Java and PHP, and `AllowedDomains` and `BlockedDomains` in C# and Go. When either is updated on an existing session, the new filter applies to the rest of that session.

With the session `idle` and no workflow run open, the developer can `GET` it, add the aggregator to `blocked_domains` on the relevant tool, and `POST` the whole `tools` array back, because the update replaces the array. The change is local to this session and leaves the underlying agent untouched.